**Worked example: planning a road trip with adaptive thinking and a tool (Python SDK, Claude Opus 5)**

Extended thinking, in which Claude reasons step by step before its final response, helps with anything that involves trade-offs or comparing options, as well as with math, multi-step logic, code debugging and regulatory analysis. A two-stop road trip out of San Francisco that balances weather against drive time is such a trade-off. This agent loop request gives Claude Opus 5 one weather tool and asks for the plan.

```python
import anthropic

client = anthropic.Anthropic()

weather_tool = {
    "name": "get_weather",
    "description": "Get the current weather for a city.",
    "input_schema": {
        "type": "object",
        "properties": {
            "city": {"type": "string", "description": "City name"}
        },
        "required": ["city"],
    },
}

response = client.messages.create(
    model="claude-opus-5",
    max_tokens=16000,
    thinking={"type": "adaptive", "display": "summarized"},
    output_config={"effort": "high"},
    tools=[weather_tool],
    messages=[
        {
            "role": "user",
            "content": "Plan a road trip out of San Francisco with two stops, "
                       "weighing weather and drive time.",
        }
    ],
)
```

The tool is a dictionary with three keys: `name`, `description` and `input_schema`. In the `thinking` argument, `"display": "summarized"` is the part that returns the reasoning text, so it can be read alongside the final answer.

The output of the loop arrives in three stages. Thinking blocks come first, and in them Claude Opus 5 works through the trade-offs. Tool calls to `get_weather` follow, checking each city. A text block with the actual recommendation comes last.